A copy of Claude Code that came from a package manager and now duplicates the native install is removed through that same package manager. Windows users who installed with WinGet run `winget uninstall Anthropic.ClaudeCode`. Mac users who installed with Homebrew run `brew uninstall --cask claude-code`, and the cask name has to match the one originally installed, so the command becomes `brew uninstall --cask claude-code@latest` for that cask.